**Which kinds of block can open in a Claude stream**

A stream parser for the Claude Messages API should expect more than text when a block begins. Twelve kinds are possible. Text arrives as `TextBlock`, thinking as `ThinkingBlock` or `RedactedThinkingBlock`, and tool use as `ToolUseBlock` or `ServerToolUseBlock`. Six types hold tool results: `WebSearchToolResultBlock`, `WebFetchToolResultBlock`, `CodeExecutionToolResultBlock`, `BashCodeExecutionToolResultBlock`, `TextEditorCodeExecutionToolResultBlock` and `ToolSearchToolResultBlock`. The last is `ContainerUploadBlock`. Whichever it is, the object appears in the `content_block` field of the `content_block_start` event.